**`base_model`**

`base_model` is an optional header object in the variant manifest of Anthropic's claude-for-manufacturing plugin. When present it carries three fields: `document_ref`, `name` and `version`. The contract states that the base model is never modified; variants are new documents or clearly named configurations.

```yaml
base_model:
  document_ref: "fusion://Fairview/BracketUpper/v7"
  name: "Bracket, Upper, 4471"
  version: 7
```

A hand-authored manifest leaves it null.